**Q: My understanding is that the merger-model skill works through a fixed sequence, starting with inputs and ending with the deliverables. Have I got that right?**

Yes. The merger-model skill in Anthropic's anthropics/financial-services repository, part of the investment-banking plugin, lays out a workflow of seven steps:

1. Gather inputs
2. Purchase price analysis
3. Sources and uses
4. Pro forma EPS (accretion/dilution)
5. Sensitivity analysis
6. Breakeven synergies
7. Output

Step 4 compares the pro forma earnings per share (EPS) with the standalone figure to show accretion or dilution. Step 6 finds the minimum synergies needed for the deal to be EPS-neutral in Year 1, and step 7 produces an Excel workbook and a one-page summary.